The `auto` permission policy of Claude Managed Agents allows a tool call to pause until it receives approval. Answering falls to the code that streams the session's events, which sends a `user.tool_confirmation` event with the result `allow` or `deny`. Two rules govern the answer. If nobody is watching the run, it is `deny`. Replying `allow` to every paused call is never acceptable. In this Ruby fragment, `approve` is a method you write, which asks a person or applies your own rule.

```ruby
if event.evaluated_permission == :ask
  client.beta.sessions.events.send_(
    session.id,
    events: [{
      type: "user.tool_confirmation",
      tool_use_id: event.id,
      result: approve(event) ? "allow" : "deny"
    }]
  )
end
```